**Q: A colleague told me zero data retention covers everything on Claude Platform, workflow runs included. True?**

Your colleague is mistaken on this one. Claude Managed Agents is not eligible for zero data retention (ZDR), and that includes dynamic workflows, the beta feature that lets an agent write a workflow (a program that runs many agents) and start runs of it.

One exception exists: self-hosted Managed Agents under Legacy ZDR. Both parts of that description matter, since the exception names the self-hosted form and the Legacy ZDR arrangement together. Outside it, treat Managed Agents as not ZDR-eligible. Managed Agents sessions are stateful resources, and their transcripts persist until you delete them. The status applies to `/v1/agents`, `/v1/sessions` and `/v1/environments`.